After an earnings report, an analyst wants to know why the stock moved, how far the forecast missed, and which cells in the model need attention. All three answers arrive in one document, the brief written by Claude Cowork once it has compared the earnings release and call transcript with the attached model. Cells are identified exactly, with references like Assumptions!C7, so the analyst knows where to look when the workbook is opened.